Code that assumes the reply is at position zero of `Content` goes wrong once a Claude response includes thinking. Thinking is listed before the answer, and there may be more than one such block, so no fixed index identifies the text. Selecting by type avoids the problem. In the Anthropic C# SDK the leading items are `ThinkingBlock` objects, and the answer is the `TextBlock` found by `TryPickText` or by this LINQ filter:

```csharp
var texts = response.Content.Select(b => b.Value).OfType<TextBlock>();
```